The built-in browser in Claude Cowork and the Claude in Chrome extension share the same three safety layers. First, a per-site permission prompt appears before Claude acts on a new site. Second, a blocklist covers high-risk sites. Third, safety checks run on every action. These layers apply whether Claude is working in its own browser inside the Claude Desktop app or in the user's Chrome browser.